Daniel, a contractor, needs the contents of an older revision of something a former colleague registered for Claude. He passed two identifiers one after the other in his Python call, and Python rejected the arguments.

He was using the beta skill version methods of the Anthropic Python SDK. On `client.beta.skills.versions`, the methods `retrieve`, `delete` and `download` share the signature `(version, *, skill_id)`. The `*` means that `skill_id` has to be passed by keyword.

```python
# client: Anthropic Python SDK client
info = client.beta.skills.versions.retrieve(version, skill_id=skill_id)
content = client.beta.skills.versions.download(version, skill_id=skill_id)
gone = client.beta.skills.versions.delete(version, skill_id=skill_id)
```

`retrieve` calls GET /v1/skills/{skill_id}/versions/{version} and returns a `BetaSkillVersion`. `delete` sends DELETE to that same path and returns a `BetaDeletedSkillVersion`. The method Daniel wants is `download`, which calls GET /v1/skills/{skill_id}/versions/{version}/content and returns a `BinaryAPIResponse`.